**Q: A percentage is fine, but I'd rather see dollars spent against my gateway limit in Claude Code's status line. Is that available, and does it match what we're billed?**

Dollar figures are available in `rate_limits.spend_limit` when you work behind a Claude apps gateway with spend limits. `used_usd` is your estimated spend so far, `limit_usd` is your limit, both in US dollars, and `period` tells you whether the limit is `daily`, `weekly`, or `monthly`. These three fields need v2.1.284 or later on Claude Code and on the gateway.

Don't read `used_usd` as an invoice. The gateway derives it from token counts, which makes it an estimate rather than a billed amount. The fields may be missing even when `spend_limit` is present.